`block.to.model` holds the name of the model that takes over in a Claude API stream using server-side fallback, the beta feature (header `server-side-fallback-2026-07-01`) that retries a refused request on another model in the same call. Python SDK code first sets a variable from `event.message.model` on `message_start`. It then overwrites that variable with `block.to.model` at each `content_block_start` event whose block type is `fallback`. Here `stream` is the result of `client.beta.messages.create` with `stream=True`.

```python
model = None
for event in stream:
    match event.type:
        case "message_start":
            model = event.message.model
        case "content_block_start":
            block = event.content_block
            if block.type == "fallback":
                model = block.to.model
```